Twenty-four hours is the window a user gets from the Enterprise Search digest when no flag is supplied, because the command falls back to `--daily`. To look back over seven days, the user passes `--weekly`. Both flags appear in the argument hint of the digest skill in Anthropic's anthropics/knowledge-work-plugins repository, alongside a third option for custom ranges:

```
argument-hint: "[--daily | --weekly | --since <date>]"
```